**What's the shape for a document inside a tool result? And an image?**

*Experienced with the Claude API, but so far my custom tools have only returned text.*

Make the `content` of the `tool_result` (your reply to Claude's tool call) a list, and place the `document` or `image` block in it next to any `text` blocks. Each has a `source` object describing the data. A plain-text document looks like this:

```json
{
  "type": "tool_result",
  "tool_use_id": "toolu_01A09q90qw90lq917835lq9",
  "content": [
    { "type": "text", "text": "The weather is" },
    {
      "type": "document",
      "source": { "type": "text", "media_type": "text/plain", "data": "15 degrees" }
    }
  ]
}
```

A base64 JPEG fits in the same list as `{"type": "image", "source": {"type": "base64", "media_type": "image/jpeg", "data": "..."}}`. Results for computer use and browser use members cannot contain `document` blocks.